Client-side fallback is the beta Claude SDK middleware that resends a refused Messages API request to another model from your list. Its retry fails when the refused request continues a message thread. This limit reaches the SDK's tool runner, since the tool runner relies on message threads by default. A client that has the middleware and runs the tool runner with default settings is exposed to these failed retries.